Undoing a bad experiment on a podcast show-notes writer has meant pressing undo in an editor and hoping nothing was missed. The developer also plans to add a skill file that doesn't exist yet and isn't sure how to record a change that has no earlier version.

Eval hill-climbing (`/claude-api hillclimb`), the loop of changing a Claude-powered app and re-running a fixed eval, handles both cases. Each round edits the actual files in the codebase and saves the diff to `vN/change.patch`, where `vN` is that round's directory, such as `v4`. The patch is the round's record of what changed, and it lets the round be reverted cleanly if the score drops.

For a brand-new artifact with no prior version, like the new skill file, the diff is taken against `/dev/null`, so the patch contains the entire file as an addition.